**Briefing for frontend developers: the commerce-agents web apps**

**Scope.** Anthropic's anthropics/commerce-agents repository includes eight web apps, a storefront app and a merchant app for each of its four example verticals. All eight import one npm package, `web-shared/`.

**Installation.** The npm workspace declared in `examples/package.json` consists of `web-shared` plus every `*/storefront-web` and `*/merchant-web`. One command from the repository root installs the whole set:

```bash
(cd examples && npm ci)
```

**What is already built.** The shared package contains the API client, the session and turn hooks, the transcript and inspector components, common primitives and icons, and the `storefront/` and `portal/` app frames. It also defines the event types in `protocol.ts`, a mirror of `commerce_common/streaming.py`. The plumbing for sessions, streaming and rendering thus exists in one place.

**What each app supplies.** An app keeps its own components. For every presentation tool there is one entry in `components/generative/`, typed by that app's `lib/types.ts`. Since all of them follow the payload schemas in `shopping_agent/tools/presentation.py` and `merchant_agent/tools/presentation.py`, the examples README describes the four frontends as four builds of the same schemas and a deployment's own frontend as a fifth.

**Checking a component.** The README's advice when changing a component is to open `/showcase`. Every app serves that page, and it draws each component from `lib/showcase-fixtures.ts` with no need for the API or an API key.

**Trying it against the agents.** `python scripts/run_demo.py <vertical>` starts a full demo and prints the storefront's showcase URL once it is up. For ports, sample prompts for both surfaces, and the vertical's additions to the libraries, read the README in that vertical's folder.